The `rbac_role_grant_updated` activity, returned by the Claude Compliance API from `GET /v1/compliance/activities`, records that an admin requested a capability grant for an RBAC (role-based access control) custom role, or removed it. Its `action` is `"requested"`, `"removed"` or `"unspecified"`. The `grant_type` string gives the type of capability grant, and the activity also carries `role_id`. It captures the admin's change to the role. Whether the grant is currently in effect on the role is reported separately.